An integration that calls `/v1/organizations/tunnels` is using Admin API endpoints that have been superseded. They stay available for the length of a migration window. Their successor in the Claude API is the Tunnels API, with paths that begin with `/v1/tunnels`. Anyone moving to it must send the header `anthropic-beta: mcp-tunnels-2026-06-22`, and should know that it is a research preview that can change with no deprecation period.